**How to build a per-project spend report across child organizations**

Suppose a finance team wants one month of Claude cost by project for several child organizations. The Usage and Cost Analytics API supports this through its beta project reports (beta header `analytics-usage-cost-2026-08-24`). A parent organization's key is the key that reports across all the children.

1. **Choose the organizations.** With the parent key, grouping or filtering by project needs every organization in the request to have access to project tags. A single organization without access makes the request return `400`. Put only the organizations that have access in `organization_ids`, written `organization_ids[]` in a URL.

2. **Group by project.** Send `group_by[]=claude_project_id` to the cost endpoint. Leave `time_bucket_width` unset or set it to `1d`, keep the range to 31 days or fewer, and add no other dimension such as `model`. A parent key has no hourly or per-minute option for this grouping.

3. **Look up project names.** The rows identify projects by `claude_project_id`. Get Chat Project Usage and Get Project Usage are closed to the parent key, so fetch names with the Analytics API key of each child organization.

4. **Merge upgraded projects.** A classic project bundles chats and has an ID that begins with `claude_proj_`. An upgrade creates a project with a separate `chan_` ID, and the classic project retains its original one. The report can therefore show one project under two IDs. Add those rows together for the project's total, and when you filter to that project with `claude_project_ids[]`, include an entry for each ID.